**Why Claude doesn't see your commits, issues, or pull requests**

If you've added a GitHub repository to Claude and ask it to summarize open issues, list recent commits, or describe a pull request, Claude won't have that material from the repository. The same goes for repository metadata. This is the boundary of the GitHub integration, the Claude feature for adding repository content to chats and projects: it passes along only the names of files and what those files contain.